Claude Tag does not pass every Slack post to Claude, so the session transcripts that the Compliance API returns to Claude Enterprise organizations cannot stand in for Slack history. An export of those transcripts through the remote session endpoints can lack posts that exist in Slack. An organization that needs every post has to keep its Slack history.